A wedding photographer, Yetunde Bailey, is taking two assistants to a destination shoot. One flies out early to scout locations, and the other joins only for the ceremony day. She wants a single trip in which each person is attached to the right plans, and she is nervous that an assistant tool might alter her real bookings.

With the Tineo plugin connected, Claude can create the trip, add or edit itinerary items, invite her travel companions, and assign travelers to individual plans. The early flight goes to one assistant and the later one to the other. She needs a Tineo account. Her worry is answered by a stated limit: changes update the Tineo itinerary and do not book, cancel or change reservations with travel providers or charge her card. Moving a real flight is something Tineo does not do for her.